**Q: I retried after Claude Code's "couldn't read the stored credentials" error, and now the MCP server says it needs authentication. Keep retrying?**

This is the point where you sign in. When the server reports that it needs authentication after you retry `Couldn't read the stored credentials for MCP server "<name>"`, Claude Code found no sign-in it can use for that server.

Sign in interactively in one of two ways. Run `/mcp` inside a Claude Code session, or run this in your shell, with the server's name in place of `<name>`:

```bash
claude mcp login <name>
```

One version caveat: before v2.1.307, a `claude -p` or Agent SDK run on a Mac with a locked login keychain also reported the server as needing authentication.